**Q: I can't find `memory_store.updated` in the Managed Agents webhook event list. How do I get notified when a single memory changes?**

You can't get that through webhooks. Managed Agents leaves out `memory_store.updated` on purpose, and neither individual memories nor memory versions produce any webhook event. The webhook types for memory stores are the store-level ones: `memory_store.created`, `memory_store.archived` and `memory_store.deleted`.

To follow changes to individual memories, poll the memory-versions endpoints and compare the results with what you saw last time. Deleting a store follows the same pattern: it cascades to the store's memories and versions without per-memory events, so the single `memory_store.deleted` event is your only signal.